**Fallback on Claude Platform: what it is and where it runs**

Fallback on Claude Platform means turning to another model when a request is refused. It is supported in two places. With server-side fallback, the change of model happens on the server. With fallback in the SDK, the change is made through the client library that the application uses to call the Claude API. Both respond to the same event, a refused request, and differ in where the handoff takes place.